The `auth` body parameter of the Claude API's beta Update Bundle Credential endpoint describes how a Claude Tag Bundle credential authenticates to an outside service. Its `type` must match the type that the credential already has. How the update is applied depends on that type:

- For `bearer` and `basic`, the object sent replaces the whole existing object.
- For `gcp_service_account_key` and `oauth2_jwt_bearer`, a field left out is unchanged.

Changing a setting in `auth` requires including the secret.